**Sandbox delete commands returned. How do I know it's time to uninstall the Managed Agents charts?**

On a self-hosted Claude Managed Agents Kubernetes install, check what's left in the sandbox namespace, and rerun the check until the sandboxes, their pods, and their volumes no longer appear:

```bash
kubectl -n cma get sandboxes,pods,pvc
```

Don't wait for `cma-egress` pods. If you have any, they stay up until the final step, which removes both Helm charts and both namespaces:

```bash
helm uninstall cma --namespace cma
helm uninstall cma-server --namespace cma-server
kubectl delete namespace cma cma-server
```

The namespace deletion takes everything still inside `cma` and `cma-server`, including Secrets and any database running there. A database outside those namespaces is left as it is.